User-defined labels on an Anthropic Workspace take the form of string key-value pairs, and a key is not allowed to start with the prefix `anthropic`. A Terraform configuration can read these pairs as a Map of String through the Anthropic Terraform provider. They appear in the `anthropic_beta_workspace` data source under the read-only attribute named `tags`.